**Q: I learn better from something I can execute. Is there a full example of cutting Claude API costs from start to finish?**

Yes. Anthropic publishes a cookbook called "Cost optimization on the Claude API" at `https://platform.claude.com/cookbook/cost-optimization-cost-optimization`. It is a runnable, end-to-end worked example of the cost-optimization workflow.

Two cautions apply when you carry it over to your project. Take per-model prices from Anthropic's live Pricing page. Also, the cookbook's client-side prune recipes, which trim earlier conversation turns in your own code, do not account for preserved thinking, so Anthropic's Preserved thinking page governs which history edits are valid.